Before the annual planning offsite, a chief operating officer wants help with three questions: whether pay is competitive, how many people each team should have next year, and what the pattern of departures looks like. Anthropic's HR Plugin, designed primarily for Cowork and also working in Claude Code, has a skill for each one. Skills are domain knowledge that Claude applies automatically when relevant.

On pay, the `compensation-benchmarking` skill benchmarks compensation against market data, covering base, equity and total comp. On team sizes, the `org-planning` skill handles headcount planning, org design and team structure optimization. On departures, the `people-analytics` skill analyzes workforce data such as attrition trends, engagement signals and diversity metrics.

Because all three are skills rather than slash commands, the COO has nothing to invoke explicitly, and each works without any integrations.